Cache-adjusted accounting prices an eval run with cached input at its own rate, which on the Claude API is below the fresh-input price; the exact cache-read price differs by model. Flat accounting makes no such adjustment. At high cache rates the two totals for one run move apart quickly. Doing the arithmetic on paper with the rate card before spending can exclude entire configurations from a cost search with zero eval runs.